**Final-answer tool: the schema is the output**

A final-answer tool is a tool defined for a Claude API agent with one job: the model calls it to submit its result. The tool's schema is the output, so the fields in that schema determine what the agent hands back. Among the ways to shape an agent's output and so reduce the output tokens it writes, this is the tightest. Like any output shape, it can leave out content that the task needs, so its schema is validated on the eval.